**I run a small shop and I'm nervous about software doing things behind my back. Will Claude for Small Business start sending emails and posting for me the minute I turn a workflow on?**

No. By default, every workflow in Claude for Small Business starts in approval mode, which means Claude drafts the work, stages it, and then waits for your OK. Once you're comfortable with how a given workflow behaves, you can let it run on its own. That decision is made one workflow at a time, so you could let the workflow that answers inbound leads run by itself while the others keep waiting for your approval. The choice is reversible as well: you can switch a workflow back to approval mode whenever you want.